**Q: I thought `strict: true` only did something when the tool call is forced. Should I delete it now that we run Claude Fable 5.2?**

Keep it. `strict: true` is set on the tool definition and keeps the arguments valid against the tool's input schema. On Claude Fable 5.2, which rejects forced tool use, that still holds under `tool_choice` `{"type": "auto"}` when `stop_reason` is `tool_use`, so check the stop reason before trusting the input.

What you do have to drop is the `any` half of the old pairing. `tool_choice` `any` plus `strict: true` applies only on Claude API models that support forcing, such as Claude Opus 5 and Claude Fable 5. On Claude Fable 5.2, `any` returns a 400. Since `auto` doesn't guarantee a call, ask for the tool in the prompt and retry when none is made.